**Can our company automate this at all?**

Every week, a developer at a museum ticketing company clicks through claude.ai to adjust which outside services Claude may call from team channels. She wants to replace the clicking with a script, and first needs to know whether her organization is eligible and how settled the interface is.

The Claude Tag API fits the job. It manages a Claude Tag Bundle's domain entries, the rules that allow or block Claude's network requests to named hosts. Two conditions apply. The API is available to Claude Enterprise organizations only, so an organization that isn't on Claude Enterprise can't use it. It is also in beta, and its beta header is `experimental-claude-tag-2026-10-21`. In the Python SDK, the domain entry methods sit under the beta namespace, at `client.beta.organization.claude_tag.bundles.domains`.